**Q: Am I right that `/employment-legal:customize` checks with me before it actually writes anything to my config?**

Yes. The `customize` skill in the employment-legal plugin of Anthropic's claude-for-legal repository gives Claude a set order for each edit. Claude is to show the current value, ask you for the new one, explain what changes downstream, and get confirmation. Writing to the config is the last step. The downstream explanation tells you how the plugin's other work is affected; changing the severance framework, for instance, alters the baseline that `/termination-review` uses.

One of the skill's guardrails also limits scope: "One change at a time. Don't re-ask the whole interview." An edit therefore stays on the setting you picked rather than turning into a repeat of the cold-start setup.